Marco had just connected a trading-data plugin to Claude and stared at an empty chat box, unsure what sort of question it could handle.

The plugin was Coinversa Pulse, which brings live Hyperliquid data into Claude, and its marketplace listing offers starter questions. Marco could ask, "Are the best traders long or short Bitcoin right now?" or "Where are the big liquidation clusters on ETH?" For equities the listing suggests "What are top traders and whales doing on the S&P 500?" and for metals "Is gold crowded? Is open interest building into this move?" A ranking question appears as well: "Who are the most profitable traders this month?" Marco copied the gold question first, since he followed that market. The listing notes that the answers are market data and analytics, not investment advice.